Designating a primary owner for a Claude workspace is a way, according to Anthropic, for an organization to enhance its security and information management. Anthropic presented this ability on September 10, 2024 as part of the security and administrative controls meant to manage and protect a company's sensitive data. The feature that provides it is role-based access with fine-grained permissioning, included in the Claude Enterprise plan.